Plugins in Claude for Government do not move to newer versions by themselves, because each one remains at the version its administrator uploaded most recently. Getting a newer release to members takes one upload of the new archive, after which members who have the plugin get the update with no action of their own. The route for that upload in the admin portal is **Settings > Config**, then the **Plugins** card, then **Add plugins**.